An associate at a law firm handles inventions for several clients. When he starts a review, Claude asks which engagement it belongs to, though his in-house friend never sees that question.

The difference comes from matter workspaces in Anthropic's ip-legal plugin (anthropics/claude-for-legal). The `invention-intake` skill checks `## Matter workspaces` in the practice-level CLAUDE.md. If `Enabled` is `✗`, the default for in-house users, it uses practice-level context and the matter machinery stays invisible.

When workspaces are enabled and no matter is active, the skill asks the user to say `practice-level` or to run:

```
/ip-legal:matter-workspace switch <slug>
```

It then loads the active matter's `matter.md` for context and overrides, and writes outputs to `~/.claude/plugins/config/claude-for-legal/ip-legal/matters/<matter-slug>/`. The skill tells Claude never to read another matter's files unless `Cross-matter context` is `on`.